Resumable Messages, Claude's beta feature for resuming a turn, has two restrictions on Amazon's Bedrock platforms. The first applies to both Amazon Bedrock and Amazon Bedrock (bedrock-runtime): the feature is not available in AWS GovCloud. The second applies to bedrock-runtime, where it works through InvokeModel only and cannot be used through Converse.